An engineer on an agent framework notices that a rerun of a command reports blocked actions from the previous attempt, and that two long commands with the same beginning share each other's errors.

The Anthropic Sandbox Runtime stores violations under an attribution key, by default the wrapped string, and keys compare on only their first 100 characters. Long commands sharing a prefix therefore cross-attribute, and a rerun of the same text inherits the earlier run's events. The README recommends an opaque per-invocation `commandId`, such as a tool-use id, in the fifth argument of `wrapWithSandbox`:

```typescript
const wrapped = await SandboxManager.wrapWithSandbox(
  command,
  undefined,
  undefined,
  undefined,
  { commandId },
)
const annotated = SandboxManager.annotateStderrWithSandboxFailures(
  commandId,
  stderr,
)
```

The same non-empty string must go to `annotateStderrWithSandboxFailures` or `getViolationsForCommand`. An empty `commandId` counts as none, so the key is the command.